**Signing in to Claude for Government before single sign-on exists**

*Chicken-and-egg problem: how do I log in to set up SSO when SSO isn't set up? And I assume that method disappears afterwards?*

Until single sign-on is connected, Claude for Government tenant administrators use a link sent by email. Enter your email, select **Email me a sign-in link**, and open the link from your inbox. From there you can reach the tenant view and continue the setup wizard.

The emailed link does not disappear once single sign-on is connected. Administrators keep it as a fallback. One condition applies: the link works for addresses at a verified domain, meaning an email domain that your tenant has claimed and verified on the wizard's Domains step.